**Getting the organization's settings back**

Chen, a consultant on his firm's Claude for Enterprise plan, has a shell that exports a custom `ANTHROPIC_BASE_URL`. `/status` in Claude Code says his organization's settings weren't fetched, and he wants them back.

Claude Code skips the server-managed settings fetch when the shell exports a non-default `ANTHROPIC_BASE_URL` or a `CLAUDE_CODE_USE_*` provider variable. Chen has two fixes. He can delete the export, or set the variable to an empty string in the `env` block of his user settings, which applies before the eligibility check:

```json
{ "env": { "ANTHROPIC_BASE_URL": "" } }
```

Both depend on the user acting. An administrator who wants policy enforced without relying on people to change their shells should use endpoint-managed settings, deployed to devices through MDM profiles, registry policies or managed settings files.